`logSize` is an optional number in the init config of the Zoom Meeting SDK React Native wrapper, and the Zoom plugin's Wrapper API Reference marks it for Android. The same reference marks `bundleResPath`, `appGroupId` and `replaykitBundleIdentifier` for iOS; each of those is an optional string. The Zoom plugin is a partner-built Claude plugin in Anthropic's knowledge-work-plugins repository.

```ts
logSize?: number                    // Android
bundleResPath?: string              // iOS
appGroupId?: string                 // iOS
replaykitBundleIdentifier?: string  // iOS
```